Mei types each of her team's benchmark tasks into the coding agent by hand, watches it work, and ticks a spreadsheet. She wants a CI script to do this overnight with nobody at the keyboard.

Claude Code can run non-interactively with `claude -p`. The example shell loop in Claude Academy's AI-native SDLC playbook uses it for each eval, a JSON file holding a prompt and the checks that define an acceptable result. Here `$eval` is that file's path and `/tmp/run` is a scratch checkout:

```bash
( cd /tmp/run
  claude -p "$(jq -r '.prompt' $eval)" \
    --allowedTools "Read,Edit,Bash(make test)" \
    --output-format json > /tmp/result.json
  /tmp/evals/check.sh "$eval" /tmp/result.json ) || failed=$((failed + 1))
```

`jq` pulls out the prompt, `--allowedTools` names `Read`, `Edit`, and `Bash(make test)`, and the JSON output goes to `/tmp/result.json`. The suite's `check.sh` script then grades the run, and each failure adds one to `failed`.